**How to find and fix rigid layouts with Claude Code**

These steps draw on Anthropic's article "Build responsive web layouts" (October 10, 2025).

**Install and launch.** The article gives an npm command for installing Claude Code:

```
npm install -g @anthropic-ai/claude-code
```

Inside the project, start it with:

```
claude
```

**Locate the failure.** When the navigation is what breaks, first use the browser's responsive mode to identify the exact viewport width where it goes wrong. Typical symptoms are items wrapping unexpectedly, too little space for menu text, and dropdown menus extending past the viewport's edges.

**Check the breakpoints.** Breakpoints are the widths at which media queries change the styles. Many layouts use the standard 768px and 1024px, yet need adjusting at different widths where their content wraps or overflows. The article recommends auditing them so they follow content needs and not generic device widths.

**Ask for an audit.** The suggested prompt is "find rigid layouts and suggest flexible alternatives". Claude Code then examines grid configurations, fixed-width containers and inflexible flexbox patterns across the project.

**Know the usual culprits.** The article names three: containers with fixed pixel widths instead of `max-width` values, Grid configurations that use `repeat()` with fixed pixel columns, and absolute positioning that assumes particular viewport dimensions. Claude Code can suggest fluid alternatives, such as `max-width` with percentage-based constraints or `auto-fit` Grid columns with `minmax()`.

**Test the result.** In the article's example dashboard refactor, Claude Code checked the updated styles for horizontal overflow at 320px and 512px. It then generated a Playwright suite covering iPhone SE, iPhone 12, iPad, iPad Pro and Desktop sizes to guard against later regressions.